Sending a page through the `pager` capability is the one outbound action that a tool binding may carry in Anthropic's On-Call Kit. Write credentials to monitored systems are unsupported, and bindings between capabilities and tools stay read-only, with the opt-in alert-editor extension as the sole permitted exception. These rules appear under the heading Access posture in the `STACK.md` template, found at `templates/STACK.md` in the anthropics/oncall-kit repository.